Before planning a batch job around responses of up to 300k tokens, a developer should check that the chosen model is among those that support the longer limit. The supported set is Claude Haiku 5.5, Claude Sonnet 5.5, Sonnet 5, and Sonnet 4.6, and Claude Opus 5.5, Opus 5, Opus 4.8, Opus 4.7, and Opus 4.6. For these models, the limit is available in beta on the Message Batches API through the header `output-300k-2026-03-24`.